# Support Reply: "Can I Use Threshold Compaction with Claude Haiku 4.5 on Foundry?"

**The developer wrote:** "Our chat app runs on Microsoft Foundry. I saw Claude Haiku 4.5 named among the models for threshold compaction. Which Foundry variant do I need?"

**Reply:**

Neither variant lists it. Threshold compaction, the beta feature that summarizes older context automatically at a token threshold, has no Claude Haiku 4.5 entry on Microsoft Foundry (hosted on Anthropic) or Microsoft Foundry (hosted on Azure). Claude Models on Google Cloud (Google managed) has none either. Claude Mythos Preview is absent from the same three offerings.

Where Claude Haiku 4.5 is listed, it is under Managed Agents, for example on the Claude API. Both Foundry variants offer this feature through the Messages API only, in beta, and so does the Google-managed offering. Its sibling, Claude Models on Google Cloud (Anthropic managed), adds Managed Agents in beta.

To stay in the Haiku family, look at Claude Haiku 5.5. It is one of seven models supported for the feature on both Foundry variants and on the Google-managed offering:

- Claude Haiku 5.5
- Claude Sonnet 5.6, Claude Sonnet 5.5, Claude Sonnet 5
- Claude Opus 5.5, Claude Opus 5, Claude Opus 4.8

If your deployment is hosted on Azure, those seven are all of your options.

Should you consider Sonnet instead, check the version. The three in the list above are supported on all three offerings through the Messages API in beta. Claude Sonnet 4.6 is supported on Anthropic-hosted Foundry and Google-managed Google Cloud, but Azure-hosted Foundry leaves it out.